For Claude to help customers through tools, it has to understand what each tool does and which input it takes. The Claude Cookbook recipe "Creating a customer service agent with client-side tools" (April 3, 2024), built in Python on the `anthropic` SDK with `claude-opus-5-5`, passes that information in a `tools` list on every request:

```python
response = client.messages.create(
    model=MODEL_NAME, max_tokens=4096, tools=tools, messages=messages
)
```

Every entry in the list has a `name`, a `description` and an `input_schema`. The recipe's conclusion credits effective tool use to clearly defined descriptions and schemas.